**Q: Where's the list of banks I've connected to Claude?**

It's on the Personal Finance page, the beta feature for Pro, Max, and Ultra plans in the US that links bank, credit card, loan, and investment accounts to Claude. How you open the list depends on the platform. On the web and in Claude Desktop, click the three-dot menu ("...") at the top of the page and choose "Manage linked accounts." In Claude for iOS and Claude for Android, tap the gear icon instead. From that list you can select "Sign in again" on a bank whose access has ended, "Unlink" a bank, or "Unlink all banks."